Granted is a plugin for finding grants, listed in the Claude marketplace at claude.com/marketplace/plugins/granted. The listing page carries an "Add to Claude" link and presents the plugin under the tagline "Discover every grant opportunity in existence." That wording is the listing's own claim about the plugin's reach. The listing goes on to describe searches for federal, state and private foundation grants, along with research on foundations and on federal award records.